The contenta-image-processing component of the Contenta Converter plugin comes with a description of when to use it. One case that the Claude marketplace listing gives is a user asking to convert image formats. Six formats are named there as included in that case: camera RAW, HEIC, AVIF, JPEG XL, PSD and PDF. The component does its work with the Contenta Converter command-line tool, `contenta`.